**Q: On PowerShell I typed `ant @completion pwsh` to set up autocomplete for the Anthropic CLI, and it acts as though the subcommand isn't there. What did I get wrong?**

The quotes are missing. Without them, PowerShell treats `@completion` as a variable and drops it, so `ant` never receives that argument. Write it this way:

```sh
ant '@completion' pwsh
```

The general form for `ant`, the command-line tool that exposes Claude API resources as shell subcommands, is `ant '@completion' {zsh|bash|fish|pwsh}`. Pick the one value that matches your shell: `zsh`, `bash`, `fish` or `pwsh`. For zsh, for example, the command is `ant '@completion' zsh`. Keep the single quotes around `@completion` when you copy the command into setup notes or scripts.